Access to outcome-oriented sessions in Claude Managed Agents depends on one beta header. Such sessions work toward a described result, and a grader scores each iteration against a rubric. Because outcomes are in beta on every model and on all three supported platforms (the Claude API, Claude Platform on AWS, and Claude Models on Google Cloud (Anthropic managed)), a developer opts in with a header, and only one value is listed as required for the feature:

```text
managed-agents-2026-04-01
```